A connection to api.pagespool.com is part of one Claude marketplace plugin, made through a component named Pagespool for Website Screenshots. It ships together with a second component, website-redesign, which handles redesigns and landing pages. Those two pieces make up what is included in the plugin Website Redesign & Landing Page Design.